# Lifecycle of a Connector Request in Claude Cowork

A sales team at an enterprise asks its administrator to let Claude Cowork, the Claude product for delegated multi-step tasks, work with one of its business apps. The request passes through controls inside the product and processes outside it.

**Stage 1: Identify the need.** A connector links an app or service so that Claude can retrieve data and take actions within it. A skill is different: it is an instruction set that Claude loads dynamically to perform a specialized task better. The team wants Claude to reach an app, so this is a connector request.

**Stage 2: Approve it outside the product.** The recommended practice is to maintain an allowlist of approved connectors and to route new requests through the organization's standard change management process.

**Stage 3: Work out who will receive it.** In-product control begins with an org-wide on/off switch and continues per group through custom roles. At the moment the admin enables the connector, it becomes available to every user on a built-in role and to every user whose custom role allows it, even though only one team asked.

**Stage 4: Announce it.** Write the rollout message for everyone who gains access. Many connectors are unusable until each user links their own account, so include directions to authenticate where individual OAuth setup is required.

**Stage 5: Keep governing.** Two more manual practices continue afterward. Quarterly curation reviews, which champions (enthusiastic adopters in each department) can drive, archive stale skills and promote high-value workflows to official plugins. Data policies and audit cadences are reviewed again at each rollout stage as more users join.